**Decision guide: .docx or EPUB with Pagespool's Markdown to Word plugin**

Pagespool's Markdown to Word plugin for Claude can deliver one text in two formats. The choice between them depends on what will be done with the result.

**Choose a Word document (.docx) when the text will be edited.** The plugin's marketplace listing says the file comes with real headings, tables, footnotes and equations, and that work on it can continue in Word. A set of notes with a few equations and footnotes that still needs revision fits this option.

**Choose an EPUB book when the text is meant for an e-reader.** EPUB is the plugin's second output, offered alongside the Word file. The listing names Kobo and Kindle as examples of the e-readers it has in mind.

**Picking one format does not rule out the other.** The EPUB is a book of the same text that would otherwise become a .docx file.

**Check the starting material.** Both uses appear in the description of the component named markdown-to-word, which is meant for cases where someone wants text as a Word document they can edit or as a book for an e-reader. That description covers Markdown the person already has, with notes and a README among its examples.

**Know what else is included.** The markdown-to-word component is one of two in the plugin. The other is Pagespool for Pandoc, which connects to api.pagespool.com.